"If an AI recommends approving a procedure, how would I know what it checked?" asks a utilization reviewer at a health plan. Anthropic's healthcare solutions page answers with a sample prior authorization review by Claude, built on illustrative data, for a robotic-assisted peripheral lung biopsy. The review first runs validation checks: the provider NPI, the procedure code (CPT 32405), the diagnosis code (ICD-10 R91.1), and the coverage policy, LCD L38319. It then tests four medical necessity criteria against documentation, such as a prior non-diagnostic bronchoscopy for "less invasive approach tried," and recommends approval. An audit trail closes the review, naming where each check came from: the NPI Registry MCP for the NPI lookup, the ICD-10 Database MCP for code validation, the CMS Coverage Database MCP for the coverage search, and uploaded files for the documentation review.